The owner of a small landscaping business handles quotes and scheduling by text from her Mac. Before adding anything to Claude, she wants the exact list of actions it would gain, so she knows what she is turning on.

The Read and Send iMessages extension for Claude provides four tools:

```
send_imessage
search_contacts
read_imessages
get_unread_imessages
```

As their names indicate, they cover sending a message, searching contacts, reading messages and fetching unread ones. Together they support the extension's purpose, which is letting Claude send, read and manage messages through Apple's Messages app on macOS. Access is gated: the extension relies on macOS automation features and needs her explicit permission through macOS security prompts before it touches Messages or Contacts.